**Q: I've seen analysis tools cite different tickets each time you run them on the same export. Does the Claude for Manufacturing breakdown skill do anything about that?**

It requires what it calls a template check. The breakdown-diagnosis skill in Anthropic's Claude for Manufacturing plugin tells Claude to run this check every time, before any technician's close-out note is cited. Every note in the history is grouped by its exact text, and each group gets a count of the distinct assets, makes and models it appears on. The grouped result goes in the figures block (`../../shared/computed-figures.md`).

According to the skill, skipping the check is how two runs on the same data cite two different sets of work orders. With the check, it says, the cited set is a function of the data.